An accountant at a company with offices in several countries is building a workbook and keeps stopping to hunt for things: an exchange rate, the right spreadsheet function, a file a colleague mentioned, the name of someone in another team. The Datarails FinanceOS connector, listed on Claude's plugin marketplace, puts these lookups into a chat with Claude. Its listing says users can look up FX rates (foreign exchange rates between currencies) and DR.GET Excel functions. They can also browse the company profile, the filebox and the org structure held in Datarails. So she can ask Claude for a currency rate, then for the available DR.GET functions, then what is in the filebox. Nothing she browses is altered, since the connector is read-only.